**When is retrying a failed Terraform apply worthwhile?**

Connecting an S3 bucket for Enterprise Frontier Safeguards customer-owned storage. Which failures go away on a retry?

**Answer:** It depends on why the apply failed. For EFS (in beta):

- **The first apply failed partway:** run the same apply again to create what's missing.
- **Another AWS account has a bucket with that name:** Terraform creates nothing, and retrying doesn't help. Delete the storage destination in the Claude Console, connect a new one with another bucket name, and apply with the commands that the **Connect storage** dialog gives you for it.
- **Your own AWS account has the bucket from an earlier apply:** keep the name, and either restore the folder's state or run `terraform import`.